A controller at a crypto fund has joined a team that already consolidates some of its repetitive ledger entries, and she wants to see what is set up before asking for more. The tres-rollup-rules skill, part of the TRES Finance plugin for Claude Code, handles this in its inventory step. A rollup rule merges many sub-transactions into one entry per day or month, and the skill has Claude fetch the existing rules so that new proposals don't duplicate them:

```graphql
query ExistingRules { subTransactionRollupRule { totalCount results { id name interval status startDate endDate createdBy lastSuccessfulRunAt rule } } }
```

Each result carries the rule's name, interval, status, dates, creator and last successful run. The `rule` field is the JSON config, holding keys such as `internal_account_id`, `asset_id`, `platform`, `balance_factor` and `fees`. The query runs through the TRES Finance MCP connector.